Box chose not to build document generation for the Box Agent in-house, even though early customers of the agent consistently requested presentations, documents and other file formats. Anthropic's Box case study gives the reasons. An in-house build would have required standing up a distributed code-execution environment across Box's data centers, and it would have had to meet the 5-nines (99.999%) reliability bar that Box's customers expect. Box's team estimated that this path would take months of engineering time.